**Three 20% shifts that test a sample size**

Multiplying the assumed effect size by 0.8, multiplying it by 1.2, and multiplying the standard deviation by 1.2 gives three alternative scenarios, each with its own recalculated number of participants per arm. Their purpose is to assess robustness. The template's closing statement calls the sample size robust to moderate deviations while cautioning that a substantially different true effect size or variance could leave the study underpowered or overpowered. Claude performs these recalculations as the "Sensitivity Analyses" paragraph of protocol Section 9.2 in Anthropic's clinical-trial-protocol skill.